Tool descriptions and schemas in the Claude API `tools` array must stay frozen for the life of a conversation on models with preserved thinking, such as Claude Fable 5.2. Preserved thinking requires that the tools sent later match those recorded in each `thinking` block's `signature`. A value inside a description that changes between requests counts as a re-render, even though the tool keeps its name. Typical culprits are a refreshed token, a date, a live listing and a version string.